**I shared my /first-week-plan skill with the other People partners on our Claude Team plan. Are they good to go, or is there a step on their end?**

They have one step: each partner has to turn the skill on. After that, they can produce a new hire's first-week plan the same way you do, because a skill is a saved set of instructions for one task and they are now running yours. In the example from Claude Academy's HR tutorial, that means the same four questions about the hire, the same kinds of source files, and the same doc format. This holds on Claude Team and Enterprise plans, provided skill sharing isn't off for your organization.